Tool calls do not always go smoothly, so an application that handles Claude's calls needs a way to deal with errors. Besides parsing Claude's `tool_use` blocks and formatting the matching `tool_result` responses, a developer writing that handling on Claude Platform has a third task, error handling. The identifier used for errors in handling Claude's tool calls is `is_error`.